**The Haiku sub-agent example asks why Apple's sales changed, yet the Q3 extraction couldn't name the specific causes. What went wrong?**

The explanation wasn't in the PDF, and a sub-agent's extraction is limited by the documents it is given. In the Claude Cookbook recipe "Using Haiku as a sub-agent", Apple's Q3 FY2023 file contained only the condensed consolidated statements of operations, balance sheets and cash flows. It had no Management's Discussion and Analysis (MD&A), the section where management typically explains the drivers of changes in net sales.

The Claude Haiku 5.5 sub-agent could still report the movements, such as the 8.2% growth in Services. To identify the specific factors behind them, it said the full Form 10-Q or the earnings release commentary would be required.